**`OutboundWebIdentityFederationDisabledException` from STS**

*Trying to get a token for the Claude API. `GetWebIdentityToken` fails with `OutboundWebIdentityFederationDisabledException`. Why?*

Your AWS account has not enabled Outbound web identity federation. Calls to the STS `GetWebIdentityToken` API fail with that exception while the setting is off, and off is its default state. The flag applies to the whole AWS account, and Workload Identity Federation (WIF) with the Claude API needs it when you use STS tokens. To fix the error, go to **IAM > Account settings** in the AWS console and enable **Outbound web identity federation**, or run the Python boto3 equivalent:

```bash
python3 -c "import boto3; boto3.client('iam').enable_outbound_web_identity_federation()"
```